At a design agency, the administrator has made a brand-guidelines plugin mandatory for all staff. Marek, a front-end developer, keeps a tweaked version with the same name in `~/.claude/skills/`. He works in the Claude Code Desktop app and finds that his tweaks never take effect.

This is how the Desktop app settles the conflict: a plugin that your organization requires loads ahead of a same-named `--plugin-dir` plugin or skills-directory plugin. A skills-directory plugin is one stored under `~/.claude/skills/` or a project's `.claude/skills/`, which describes Marek's copy.

Supplying the tweaked version through `--plugin-dir` would not change the result, since the required plugin outranks that kind of copy too. For the administrator, this means that in the Desktop app the required version is the one that loads when a local copy of either kind uses its name.